A default workspace located in the EU removes one ability from the Claude Console: it can't send a Sign in with Claude app (beta) for review, and it can't send a later change to the app for review either. Switching to another workspace doesn't help, because the Console sends reviews only from the organization's default workspace. Contact Anthropic support at https://support.claude.com/en/articles/9015913-how-to-get-support instead.